`at capacity` is a line that can appear in the tunnel client's log of a Claude Enterprise MCP tunnel. It sends you to the troubleshooting case "The tunnel is at capacity", with one exception: an older line from a Helm pod that shows `2/2`. The `2/2` value comes from the `READY` column of the pod list. A pod that stays below it belongs to the case "A rollout doesn't finish".